**How to test an uploaded custom skill with a prompt (Python)**

A custom skill is a set of instructions and optional files that you upload so that Claude can follow your organization's methods. Once you have uploaded one and hold its ID, you can try it with a single request from the Anthropic Python SDK. These steps follow the `test_skill` helper in the Claude Cookbook tutorial on custom Skills, published October 15, 2025.

1. Call `client.beta.messages.create` and choose a model. The helper defaults to `claude-sonnet-5-5` and sets `max_tokens` to 4096.
2. Attach the skill through `container`. Its `skills` list takes an object with `"type": "custom"`, your `skill_id` and `"version": "latest"`.
3. Add the code execution tool to the same request. Its type is `code_execution_20250825` and its name is `code_execution`.
4. Put the test prompt in `messages` as a user turn.
5. Pass three betas: `code-execution-2025-08-25`, `files-api-2025-04-14` and `skills-2025-10-02`.

```python
def test_skill(client, skill_id, test_prompt, model="claude-sonnet-5-5"):
    response = client.beta.messages.create(
        model=model,
        max_tokens=4096,
        container={"skills": [{"type": "custom", "skill_id": skill_id, "version": "latest"}]},
        tools=[{"type": "code_execution_20250825", "name": "code_execution"}],
        messages=[{"role": "user", "content": test_prompt}],
        betas=[
            "code-execution-2025-08-25",
            "files-api-2025-04-14",
            "skills-2025-10-02",
        ],
    )
    return response
```

The betas belong to this message request only. Creating, listing and deleting skills through `client.skills` needs no beta header, because the Skills API is generally available (GA) in SDK 2.x. A script can therefore manage skills with plain `client.skills` calls and pass the `betas` list where it sends the prompt.